Halfway through debugging a payment bug in Claude Code, Tomás needs to find which of dozens of log files mention a certain error. The last time he asked for this, pages of log lines filled the conversation, and he never looked at them again.

Subagents fit this job. A subagent in Claude Code is a delegated worker inside the same session. It does a side task in its own context and returns a summary to the conversation that spawned it. Tomás asks Claude to hand the log search to a subagent, and the main conversation receives the summary while the raw lines stay in the subagent's context.

Subagents are the choice when Claude should delegate and collect results inside one conversation, or when search results, logs, or file contents that won't be referenced again would flood it.